**TypeScript Agent SDK v0.3.286 and unconvertible tool schemas**

Version v0.3.286 of the TypeScript Claude Agent SDK marks a change in how an SDK MCP server, created with `createSdkMcpServer()`, treats a tool input schema that can't be converted to JSON Schema. Before v0.3.286, a single such schema made the server's whole tool listing fail without a warning about it, so none of that server's tools reached Claude. From that version on, only the affected tool is left out and the SDK emits a warning.